**What exactly triggers `claude_organization_settings_updated`, and is the newest one the value in force?**

In the Compliance API Activity Feed, this activity is written when someone saves a change to a setting. An admin editing the organization's retention policy is one case: it appears as a `data_retention_periods` update within `claude_organization_settings_updated`.

The newest entry is a record of the last saved change, which isn't a dependable way to learn the present value. When Anthropic changes a setting's default, the feed records nothing, so its history can be missing a change that affects you. To see what a setting is right now, call the Get effective organization settings endpoint, and use the feed for the history of saved edits.